**One toolset and one tool version for computer use**

`computer_toolset_20260801` and `computer_20251124` are the two identifiers through which Claude Sonnet 5 supports computer use, the Claude Platform capability for performing tasks on a computer. They differ in kind: the first names a toolset, and the second names a tool version.

```text
computer_toolset_20260801
computer_20251124
```

Claude Sonnet 5 works with either route, so a developer can pick between them.